**Is there a one-shot API call that tells me whether a workload authorization grant is healthy?**

The obvious candidate won't help: the Claude Managed Agents validation endpoint for OAuth credentials can't test a `wag` credential and returns a `400` error. Grants, a beta feature of self-hosted Claude Managed Agents, are checked with session tests run in order: one with only the `wag` vault, one with no vault, one with an agent that the authorization server doesn't know, one adding a scope that the agent can't have, and then a log check on the last two. When any step fails, fix the cause, wait 5 minutes, and repeat every step in new sessions. Agents should rely on the grant only after that.